**We're merging our billing assistant and our scheduling assistant into one Claude API app. The easy route is concatenating both tool lists, plus a few spares we might want someday. Unused tools are harmless, aren't they?**

They carry a risk. Too many tools can confuse the model, so the guidance for tool use on the Claude API is to limit the tool count and keep the set focused. A tool that no user needs yet still sits among the definitions that Claude chooses from.

Leave the spares out until a real task calls for them. Then go through the merged list for overlap: if both assistants had a customer lookup, keep one. For the tools that remain, use specific names and detailed descriptions, and test various scenarios to verify that Claude uses them correctly in the combined app.